The redirect URI is where `auth.claude.com` sends the customer's browser after an approval in Linked billing (Claude Platform OAuth, beta), and your back end handles the visit in four steps. First, validate the callback's `state` and `iss` values. Second, check whether an `error` parameter came instead of a code. Third, exchange the code without delay. Fourth, store what the exchange returns, because the OAuth tokens are delivered only once.